An IT director at a large logistics company is about to start a chat about buying Claude, and she worries that a complicated deal will leave her repeating everything to a person later. With Anthropic's buying agent, the Claude-powered sales chat that Carl Johnson of Anthropic described on September 30, 2026, each conversation ends in one of three ways. The first is a purchase, where the buyer goes straight to checkout. The second is a hand-off: for larger or more complex deals, the agent passes the buyer to a sales rep along with the full conversation details. The third is a quick answer, since sometimes that is all a customer needs. If the director's deal is handed off, the rep receives the details of her whole conversation.